**Q:** How do I find out which calls are blocking an idle thread? Using async tools in Claude Managed Agents.

**A:** Read `stop_reason.event_ids`. With async tools (beta, header `managed-agents-2026-04-01`), a thread goes idle with `requires_action` when a call waits on you and nothing else can continue without an answer. The `stop_reason.event_ids` array names every call that waits on you at that moment.

Check the stop reason first, since `end_turn` means something else. A thread goes idle with `end_turn` when the agent waits with no script open and nothing left to read, or when you interrupt the agent.